**One activity, one position, one content**

An Access Transparency event is expected to keep the same index and the same leaf bytes (its encoded log entry) each time it is served. Four things break that expectation: new bytes, a new index, or a lost index relative to an earlier run's record for an event inside the run's window, and conflicting copies of one activity `id` in a single run or input file. Conflicting means two indices, or one index with differing content. Anthropic's verifier for the beta transparency log, `axt-verify`, exits `1` on each.